**Claude Cowork pulled the numbers straight from our decks and from FRED, so can I drop the chart into the board presentation without reviewing it?**

Do a quick spot check first, on both data sources. For the revenue side, open one of the original board decks and confirm that the figure Claude extracted matches what the slide shows. If Claude reported $14.2M for Q2 2025, for example, the Q2 deck should say the same.

For the economic side, check that the values from FRED, the site where Claude got GDP growth and inflation, line up with the quarters you requested, such as Q1 through Q4 2025. Do both checks before the chart goes into your deck, so that any mismatch gets fixed ahead of the board meeting.